**Across requests or across environments: two different handoffs**

An application on the Claude API may need data to survive two kinds of boundary. Each has its own mechanism.

**Boundary one: request to request.** The code execution tool runs in Anthropic's sandboxed container, and files in that container can outlive a request. Suppose `response1` came from a call without `container` in which Claude saved a random number to `/tmp/number.txt`. In the Python SDK, passing that container's ID as the top-level `container` argument brings the file along:

```python
response2 = client.messages.create(
    container=response1.container.id,
    model="claude-opus-5-6",
    max_tokens=4096,
    messages=[{"role": "user", "content": "Read the number from '/tmp/number.txt' and calculate its square"}],
    tools=[{"type": "code_execution_20250825", "name": "code_execution"}],
)
```

One new user message is enough for Claude to read the file and square the number. Reuse works until the container expires, 30 days after creation.

**Boundary two: sandbox to client tool.** A Bash tool or custom REPL that the developer provides runs in a separate, developer-controlled environment. Nothing persists between it and the sandbox, so `/tmp/number.txt` in the container is not a file on the user's machine. Here the handoff is explicit, and the system prompt should explain it, for example:

```text
Your execution environments do not share variables, files or state.
Use code_execution for general-purpose computation in Anthropic's sandbox.
Use client tools such as bash for the user's local system, files or data.
To move a result between environments, include the output in the next tool call.
```

To get the squared number onto the user's disk, Claude would place the value itself in the bash call rather than point to a sandbox path.